# Worked Example: Joining a Session with Virtual Audio in the Zoom Video SDK for Linux

Suppose a C++ program built on the Zoom Video SDK for Linux should join a session muted, with video off, never time out while idle, and use a virtual microphone and speaker. All of these choices go into one struct, `ZoomVideoSDKSessionContext`, which is handed to `joinSession` on the main interface `IZoomVideoSDK`.

```cpp
IZoomVideoSDKSession* join(IZoomVideoSDK* sdk,
                           const zchar_t* name, const zchar_t* user,
                           const zchar_t* jwt,
                           IZoomVideoSDKVirtualAudioMic* mic,
                           IZoomVideoSDKVirtualAudioSpeaker* speaker) {
    ZoomVideoSDKSessionContext context;
    context.sessionName = name;
    context.userName = user;
    context.token = jwt;
    context.sessionIdleTimeoutMins = 0;
    context.videoOption.localVideoOn = false;
    context.audioOption.connect = true;
    context.audioOption.mute = true;
    context.virtualAudioMic = mic;
    context.virtualAudioSpeaker = speaker;
    return sdk->joinSession(context);
}
```

The first three assignments cover the required fields: `sessionName`, `userName` and `token`, which is a JWT token. No `sessionPassword` is set, since that field is optional.

An idle timeout of 0 means the session never times out; the default for `sessionIdleTimeoutMins` is 40 minutes. The bool `autoLoadMutliStream`, not used here, auto-loads multiple streams.

Inside `videoOption`, a `ZoomVideoSDKVideoOption`, `localVideoOn` would start with video on if true. Inside `audioOption`, a `ZoomVideoSDKAudioOption`, `connect` connects to audio and `mute` starts muted.

Two further pointers handle custom video: `externalVideoSource` (`IZoomVideoSDKVideoSource*`) and `preProcessor` (`IZoomVideoSDKVideoSourcePreProcessor*`).

The call returns an `IZoomVideoSDKSession*`. Afterwards, `isInSession()` gives a bool, `getSessionInfo()` returns an `IZoomVideoSDKSession*`, and `leaveSession(bool end)` leaves the session and returns `ZoomVideoSDKErrors`.